**`GET /files/{fileId}` and `GET /files/{fileId}/export`**

In the Google Drive API v3, `GET /files/{fileId}` returns a file's metadata and accepts `fields`, `supportsAllDrives` and `acknowledgeAbuse`. Adding `?alt=media` makes the same path download the binary content. `GET /files/{fileId}/export` converts a Google Workspace file to another format; its `mimeType` parameter is required, and the limit is 10 MB. The google-drive-api skill in anthropics/claude-tag-plugins documents both.

```
GET /files/{fileId}
GET /files/{fileId}?alt=media
GET /files/{fileId}/export
```